**`include_inherited=true` in List Workspace Rate Limits**

Setting `include_inherited=true` widens the output of the Claude API's List Workspace Rate Limits endpoint. The response then contains every group with organization-level limits that the workspace can see, even groups for which the workspace has no override. For each group, it lists the values inherited from the organization alongside the workspace's own overrides.

```bash
curl "https://api.anthropic.com/v1/organizations/workspaces/$WORKSPACE_ID/rate_limits?include_inherited=true" \
    -H 'anthropic-version: 2026-10-21' \
    -H "Authorization: Bearer $ANTHROPIC_API_KEY"
```